Naming, coloring and number formatting of a bar chart in Anthropic's `/build-dashboard` skill (data plugin, knowledge-work-plugins repository) are adjusted through three options. Leaving out `options.label` gives `'Value'`; leaving out `options.format` gives `'number'`; leaving out `options.colors` gives `COLORS` with `'CC'` appended for the fill and plain `COLORS` for the border. The chart holds a single dataset, shows no legend, and uses `borderWidth: 1` with `borderRadius: 4`. These defaults belong to `createBarChart`.

```javascript
legend: { display: false },
```

```javascript
return formatValue(value, options.format || 'number');
```